**Letting the agent query MongoDB from `bash` (Path B)**

One way for a Claude Managed Agents agent to reach MongoDB in Anthropic's fraud-review cookbook is to run queries itself from `bash`. The cookbook calls this Path B. It uses a self-hosted sandbox that has `pymongo` installed and receives the `MONGO_URI` credential as a normal environment variable of the container. The Docker image for this path ships with the claude-cookbooks `mongodb_on_cma` package, though no code imports it because it is not a Python module. Its directory is `self_hosted_sandbox/`.